An accounting app's developer has a finished folder, `financial_skill/`, holding instructions and a helper script for Claude. It exists only in the repository, and the app's API requests can't refer to it yet.

The folder is a custom Agent Skill, a directory with a `SKILL.md` file plus supporting scripts or resources, and uploading it through the Claude API makes it available in the workspace. The upload can be a zip archive or individual file objects. For the archive route, build the zip like this:

```bash
zip -r financial_skill.zip financial_skill/
```

Files are identified by the file name attached to them in the upload. With cURL that name is the `;filename=` suffix, and with the SDKs it is the file name argument. The attached names need to put `SKILL.md` at the upload root or at the top of a single enclosing folder.